A computational chemist filtered his binder designs with one structure predictor for several rounds and now wonders whether a good score from that same predictor proves anything. According to the binder-gauntlet skill in Anthropic's anthropics/life-sciences repository, a check only adds evidence if the design loop did not optimise against it. Its independence principle therefore prefers predictors, seeds and physics terms outside the design objective. The trade-off is that a predictor used for selection joins the objective. The skill handles this in three ways. The A4 consensus rule, a rule stated before looking at results, is set before the first round. At least one predictor or protocol is held back for the final pass. Topic 1 of the validation dossier says which checks steered selection and which stayed independent.